**Planning checklist: four stages of a Claude fine-tuning project for litigation summaries**

Before scheduling anything, confirm the platform. Amazon Bedrock is currently the sole route to fine-tuning Claude, and the AWS launch blog post on fine-tuning Claude 3 Haiku there supplies additional details: https://aws.amazon.com/blogs/machine-learning/fine-tune-anthropics-claude-3-haiku-in-amazon-bedrock-to-boost-model-accuracy-and-quality/

Make sure stakeholders also share one definition. Fine-tuning is an advanced technique that trains Claude further on a custom dataset aligned with specific legal summarization needs. The four stages below run in the order shown.

**Stage 1: Identify errors**
- [ ] Have reviewers set aside summaries that proved inadequate.
- [ ] Watch for critical legal details that were left out.
- [ ] Watch for context that Claude misunderstood.
- [ ] Watch for legal terminology that does not suit the document.

**Stage 2: Curate a dataset**
- [ ] Compile the problematic examples from stage 1.
- [ ] Include both the original documents and the corrected summaries.

**Stage 3: Perform fine-tuning**
- [ ] Retrain the model on the curated dataset in Amazon Bedrock.
- [ ] Explain to stakeholders what changes: retraining adjusts the model's weights and parameters, which helps Claude fit the requirements of the team's legal domain and summarize according to the team's standards.

**Stage 4: Improve iteratively**
- [ ] Assign someone to keep reviewing new summaries.
- [ ] Add examples where Claude underperformed, so that its capabilities are refined further.

Each stage feeds the one after it. The errors found in stage 1 determine what the dataset contains, and that dataset is what stage 3 trains on.